**Could the way I untarred the self-hosted Claude Managed Agents release really break the server? The container comes up but can't launch its binaries, and I can run them fine as myself.**

It can, and your umask is a possible cause. A umask is the setting that decides which permissions newly created files lose. If yours was stricter than `022` when you extracted the release archive, the binaries lost their execute permission for other users, and the server container in the Docker Compose stack can't start them.

Set the umask to `022` and extract the archive again, with `<archive>` replaced by your archive's name without `.tar.gz`:

```bash
umask 022
tar -xzf <archive>.tar.gz && cd <archive>/compose
```